Priya edits a gardening club's website and has been sent last year's yearbook as a PDF. She wants the photographs out of it as separate picture files, without taking screenshots one at a time. For pulling images from a PDF, the `pdf` skill in the research-agent demo of anthropics/claude-agent-sdk-demos uses `pdfimages`, a command-line tool that belongs to poppler-utils.

```bash
pdfimages -j input.pdf output_prefix
```

The command takes the `-j` option, then the PDF to read, then a prefix for the output names. It extracts all images in the file and numbers them after that prefix: `output_prefix-000.jpg`, `output_prefix-001.jpg` and so on. Priya swaps in her yearbook's filename for `input.pdf` and a word of her choice for `output_prefix`, and she gets a numbered series of `.jpg` files starting at `000`.